Messages from sessions of another config directory are refused under two combined conditions in the Claude Agent SDK for TypeScript, starting with version 0.3.349: `CLAUDE_CONFIG_DIR` is set, and `settingSources` does not include `'user'`. An app in that configuration that wants to receive the messages adds one entry to its `settings`, named `crossSessionInbound`:

```typescript
crossSessionInbound: 'accept'
```